**Employees, Managers and Recruiters: Comparing Uses of the Darwinbox MCP Server in Claude**

The Claude marketplace listing for Darwinbox, an HR platform, describes what three groups of users can do through Darwinbox's MCP server, the connection that lets Claude act in Darwinbox.

| Group | What the listing says they can do |
|---|---|
| Employees | Check balances, apply for leave or WFH (work from home), regularize attendance, raise helpdesk tickets, pull payslips |
| Managers | Review team attendance, goals and reportees |
| Recruiters and HR teams | Search candidates, move them through the pipeline, schedule interviews, submit feedback, trigger offers, run onboarding end to end |

The employee tasks mix lookups with requests. Checking a balance or pulling a payslip retrieves information, whereas applying for leave, regularizing attendance and raising a helpdesk ticket put something into Darwinbox.

For managers, the listing uses a single verb, review, and applies it to three things: the team's attendance, goals, and reportees, the people who report to the manager.

Recruiters and HR teams have the longest list. It begins with searching for candidates, continues through pipeline moves, interview scheduling, feedback and offers, and ends with onboarding run from start to finish.

All three groups share one condition. The listing states that every action runs as the signed-in user with their existing Darwinbox role permissions. An employee, a manager and a recruiter may all use the same server, but each of them sees and changes only what their own role already allows in Darwinbox.